An error appears now and then in a bicycle repair shop's assistant: the code expects output for every web lookup and finds one without any. The assistant gives Claude a stock-check function that the shop's app runs (a client tool) and `web_search`, which Anthropic runs (a server tool).

The failing Claude API responses have `stop_reason: "tool_use"` and a `server_tool_use` block with no result block. This means Claude called the server tool and the client tool in the same group of parallel tool calls. The server-side loop handed control back before the search ran, so the missing result is expected.

The app runs the stock check and sends its output in a `tool_result` block on the next request, together with the earlier messages and the assistant's response. It builds no `tool_result` for the search. The API runs the search only after the client tool results arrive.